A coworking space operator's tracker opens a task when a security control's sign-off ends on its own and closes the task on the next `attested` event. An admin saved the same value again days ago, yet the task is still open.

The tracker is waiting for the wrong `action`. It reads `org_security_control_attestation_updated` activities from the Activity Feed of Claude's Compliance API, which cover attestations on the Security posture page. After a `lapsed` activity (an automatic end), a save with the same value is recorded as `renewed`, not `attested`. The closing condition needs to accept `renewed`.

Comparing values would not have solved it either. On both `renewed` and `lapsed` activities, `status` equals `previous_status`, so an ending and a same-value save look identical in those two fields. The `action` field is what tells them apart.